**Quick way to check whether an SSH host passes input to commands? Debugging `[EXEC_NO_INPUT]`.**

Pipe a word through `cat` on the host. Run this in a terminal on the device where Claude Desktop is installed, replacing the user and host with your own:

```bash
echo hi | ssh user@build01.corp.example.com cat
```

If commands on the host get input, it prints `hi`.

Claude Desktop shows `[EXEC_NO_INPUT]` (`Commands on <host> get no input`) during setup of an SSH remote session. To fix it, stop startup files on the host, such as `~/.bashrc` or `~/.zshenv`, from asking questions in non-interactive shells. When none of them asks, the host's administrator needs to let SSH commands receive input.